**Is there a way to get just titles for Claude's thinking?**

*Summaries are more than my interface needs. Headings would do.*

Use `"titles"` as the `display` value in the `thinking` field of a Claude Messages API request. It is a beta option, so send the `thinking-display-titles-2026-12-01` beta header with it.

```json
{"thinking": {"type": "adaptive", "display": "titles"}}
```

What you receive depends on the kind of block. A reasoning block holds zero or more thinking titles, provided that you stream the response. A progress update block holds one title at most.

Build your interface to cope with a block that has no title, since both counts allow for none. Stream the request if you want titles for the reasoning blocks.